**I already chose "Allow this version" for an MCP skill, but Claude Code prompted me again in plan mode. Bug?**

That's expected. **Allow this version**, offered in the terminal, normally skips the prompt for a skill from an MCP server until the skill's files change. Plan mode is an exception. In plan mode, with no ask rule and without the **Restrict to Always ask** option, Claude Code shows the prompt for versions you already allowed too.

That prompt isn't guaranteed in every session, though: in terminal sessions where bypass is available, the skill can load in plan mode without a prompt. With an ask rule or **Restrict to Always ask** in place, Claude needs your approval each time it loads the skill, plan mode included.